Claude's request to allow origins for a custom connector (one that a user adds by URL) can carry a warning. The warning says that Anthropic hasn't reviewed the connector or the websites that the MCP App embeds in its view's `<iframe>`. The user can still allow the origins after seeing it. No such warning appears under a Verified listing in the Connectors Directory that allows the origins.